**Q: Caching aside, does it make any difference to Claude's behavior whether I switch effort at the top level or with a system message? I'd expect identical results.**

On Claude Fable 5.1 the results can differ. Changing the top-level effort value between requests in a conversation steers Claude Fable 5.1 less reliably than per-message effort does. The model's earlier replies were written at the previous level, and it tends to stay consistent with them.

Per-message effort, a Claude API beta, is the preferred route. Keep the top-level value fixed, send the `mid-conversation-output-config-2026-07-01` beta header, and add a message like this one to `messages`:

```json
{"role": "system", "content": [], "output_config": {"effort": "high"}}
```